The Atlan plugin for Claude Code is operated through natural language prompts against a user's Atlan data catalog. Its marketplace listing gives six examples:

- "Search for all tables related to customer revenue"
- "Show me the upstream lineage for the orders_fact table"
- "Create a glossary term called 'Monthly Active Users' with a definition"
- "Set the certification status of the payments table to VERIFIED"
- "Create a data quality rule to check for null values in the email column"
- "List all data products in the Finance domain"